Deepgram keeps humans accountable in its Claude-based engineering: every production change carries human sign-off, and every deliverable has one responsible human. Kris Efland, the company's VP of Engineering, described the work that remains for people. "Getting 'water through pipes' is easy now," he said. "Getting all the bugs out still requires reading the code."